**Caching is on, but an agent still pays full price**

An agent on the Claude API sets `cache_control` correctly and still sees no cache reads. Its code rebuilds the system prompt each turn with the current time and assembles its tools in a different order on each run. Setting the parameter does not fix this, since each variation changes the request prefix and invalidates what follows. The remedy lies in request design for prompt caching: freeze the system prompt, make the tool order deterministic, and decide deliberately where volatile content sits.